`/variance-commentary` is an example skill, a written procedure that a finance team saves in Claude from a variance commentary request. It follows four steps:

1. It asks which cost center, month, and export to work from.
2. It explains each variance above 10% or $10,000 and cites the export row behind every figure.
3. It labels open items "To confirm" and puts its assumptions in a list at the end.
4. It neither sends nor posts anything.